**`src/managed-agents.ts` and `src/tools.ts`: adding a tool**

`src/managed-agents.ts` and `src/tools.ts` are the two files to edit when exposing another Claude Managed Agents endpoint through the TypeScript MCP server quickstart (`managed-agents/mcp-server-typescript` in anthropics/claude-quickstarts). The first gets a new function for the endpoint. The second gets a registration for the tool, including its scope. `src/tools.ts` uses the scope that each tool declares at registration to run the allowlist check, and a tool whose scope doesn't match its schema throws when the server starts.